Claude Slides, the feature that makes slide decks in conversations with Claude, doesn't require any files to get started. You can paste in rough notes, or use dictation or voice mode to talk through what you want to say. From there, ask Claude for an outline, correct the outline, and then ask for the deck itself.